The FLSA overtime claim template in the claim-chart skill of Anthropic's claude-for-legal repository lists four baseline elements. There is an employer-employee relationship covered by the FLSA, through enterprise or individual coverage. The employee worked more than 40 hours in a workweek. The employer failed to pay time-and-a-half for overtime hours. Finally, the employee is non-exempt, and the template notes that exemptions are affirmative defenses. As a baseline, the list must be confirmed against the controlling statute or pattern instruction.